**Saving a permanent bookmark in a local session transcript**

*Our review tool reads transcripts of sessions that ran on users' machines through the Claude Compliance API. Could we store a paging token as a "continue reading here" bookmark and reuse it next week?*

That won't work. On `GET /v1/compliance/apps/sessions/local/{session_id}/messages`, a `page` cursor (the token that the previous response returned in `next_page`) has two limits. It is valid only for the session and the `order` value it was issued for, so another session or the other sort order rejects it. It also expires 24 hours after the walk began, where a walk means one pass through the pages. A week-old bookmark gets a 400 `invalid_request_error`, and you have to start again without a `page` parameter.